Building a dashboard for a hotel chain's reservations desk, a contractor is told to use the older reports. He needs agent numbers for one particular queue and finds two paths that look nearly alike.

The Zoom Contact Center API has four historical legacy reports, all GET endpoints under `/contact_center/analytics/historical/`. The Zoom plugin for Claude, in anthropics/knowledge-work-plugins, records them this way:

- `details/metrics` lists historical detail reports (`listHistoricalDetailMetric`).
- `queues/metrics` lists historical queue reports (`listHistoricalQueueMetric`).
- `queues/agents/metrics` lists historical agent reports by queue (`listQueueAgentsMetrics`).
- `queues/{queueId}/agents/metrics` lists a queue's agents reports (`listQueueAgentMetric`).

Only the last path takes a queue ID, so it fits his case:

```
GET https://api.zoom.us/v2/contact_center/analytics/historical/queues/{queueId}/agents/metrics
```

The two similar operation IDs differ by one letter in two places: `listQueueAgentsMetrics` is the path with no ID, and `listQueueAgentMetric` is the path with one.